Software published by the Model Context Protocol (MCP) project, including its official SDKs, is ultimately intended for commercial activities. With regard to the EU Cyber Resilience Act, abbreviated CRA, the project works with a steward at the Linux Foundation when an actively exploited vulnerability or severe incident arises. This support is provided under the Linux Foundation CRA stewardship framework.